**Claude Tag API and claude.ai produce matching events**

The Claude Tag API (beta, for Claude Enterprise organizations only) and claude.ai are two places to change Claude Tag, and a given change records the same Activity Feed events from either one. A single query of the feed therefore returns changes of both origins. A small number of changes don't follow this pattern, and replacing a secret is one of them.